Streaming user-facing requests, filling the thinking phase, and acting on long tool inputs as they stream form one group of Claude API latency levers, where a lever is a change tested to cut latency. What unites them is their target: what the user sees while waiting. Their main effect is on how long the wait feels rather than how long it lasts. None of the three is exempt from testing, and each gets an eval run just as any other latency lever does.